**Q: I just installed the PDF Viewer plugin from anthropics/knowledge-work-plugins. What does `/pdf-viewer:open` actually do, and do I have to give it a file?**

It displays a PDF document in the plugin's live, interactive viewer. The command is defined in `pdf-viewer/commands/open.md` in Anthropic's GitHub repository anthropics/knowledge-work-plugins, where its description reads "Open a PDF in the interactive viewer". Its argument hint is `[path-or-url]`, meaning you can pass a file path or a URL, and the argument is optional, so the command also runs with nothing after it.

The command is intended for cases where you want to **see** a document, not just extract its text.